**Q: I want to change one organization setting in TRES through the MCP GraphQL API. I assume I have to send every other setting along with it, or they get wiped?**

No. Organization settings in the TRES MCP GraphQL API are written with the `setOrganizationSettings` mutation, and it uses patch semantics: only the fields you include are changed, and everything else stays as it is. The tres-settings-management skill in the TRES Finance plugin gives this example, which touches only the cost basis method:

```graphql
mutation {
  setOrganizationSettings(
    costBasisStrategy: FIFO
  ) {
    organizationSettings {
      costBasisStrategy
    }
  }
}
```

To find out what can be written, call the MCP `introspect` tool as `introspect("setOrganizationSettings")`. It lists all mutable fields with their types and descriptions.